`agent.md` and `deployment-weekly-field-digest.yaml` divide the Field monitor quickstart for Claude Managed Agents between them. The markdown file defines the agent: YAML frontmatter with its name, model, MCP servers and tools, followed by its written instructions. The YAML file defines when and how that agent is run, including the cron schedule, the opening message and the budget. The deployment points back to the agent definition with this line:

```yaml
agent: "./agent.md"
```